"How much text am I about to get, and can a model write it without running out of room?" A freelance protocol writer asks this while planning her review time for the treatment chapters of a drug trial plan.

For Step 3 (Intervention Details) of the clinical-trial-protocol skill in Anthropic's anthropics/healthcare repository, the answer is approximately 1,200 lines of protocol content. The step's quality checklist has Claude verify that figure before finalizing, in the item "Intervention details length: ~1,200 lines (appropriate for complexity)".

The step stays within token limits, the cap on how much text Claude can output, by focusing on Sections 6-7 only: Study Intervention, then discontinuation and withdrawal. Those two sections go into `waypoints/03_protocol_intervention.md`. This fits the skill's overall design, which its README calls "Token-Efficient": the protocol is developed in modules to stay within output limits.